# Message Batch size limits

A Message Batch, the group of Messages requests submitted together to Claude's Message Batches API, has two ceilings. It can hold up to 100,000 Message requests, and it can be up to 256 MB in size. Whichever of the two is reached first is the one that applies, so a batch of large requests can be full well before it contains 100,000 of them.